**Removing the conversational opening from a summary**

A developer who wants only the summary, with no chatty lead-in before it, can say so in three words. The need is greatest in a sparse prompt, one that gives Claude little other direction about its output. In the Claude Cookbook's August 2024 summarization guide, the multi-shot prompt (a prompt with three example summaries) sent to `claude-sonnet-5-5` handles this with the sentence "Do not preamble." The full line in the prompt reads:

```text
Do not preamble. Wrap your entire summary in <summary></summary> tags.
```